**`"defer_loading": True`**

`"defer_loading": True` is the field that defers a tool definition behind tool search on the Claude API. The Claude Cookbook's cost optimization notebook (August 9, 2026) adds it to every tool whose name is not in an always-on set, and puts the tool search tool first in the list. In this Python code, `tool_search` is the tool search tool definition, `TOOLS` holds the agent's tool definitions, and `always_on` holds the names of tools left unchanged:

```python
deferred = [tool_search] + [
    ({**t, "defer_loading": True} if t["name"] not in always_on else t) for t in TOOLS
]
```